**Q: Staring at a Claude cost report response and I can't tell which part is code execution. Is there a label I should search for?**

Search the description field for `Code Execution Usage`. The legacy Cost API for Claude Console organizations groups code execution costs under that label. Group by description to get the breakdown:

```bash
curl "https://api.anthropic.com/v1/organizations/cost_report?\
starting_at=2026-02-01T00:00:00Z&\
ending_at=2026-02-15T00:00:00Z&\
group_by[]=description" \
  -H "anthropic-version: 2026-10-21" \
  -H "x-api-key: $ANTHROPIC_ADMIN_KEY"
```

The amounts are USD in cents, written as decimal strings. You can't cross-check them against `/v1/organizations/usage_report/messages`, because the usage endpoint doesn't report code execution at all.